Claude Tag learns a team's styles and preferences as Claude follows along in a channel of a team workspace like Slack. The practical result is that the team can give Claude harder tasks over time. Claude Tag was designed with organizations in mind and is available for Team and Enterprise accounts.